Claude Haiku 5.5 defaults to `medium` effort in the Messages API, out of five supported levels that set how many tokens it spends. The model is meant for high-volume, latency-sensitive tasks, with classification, extraction and routing as examples. `medium` is the suggested start for most work, and that includes agentic coding. Choose `high` for knowledge work, longer agent tasks and strict instruction following.